**Q: If I drop the deprecated billing scope from our Linked billing app and something breaks, I can add it back afterward, can't I?**

You can't. In the Linked billing beta on Claude Platform, an OAuth app's **Permissions** tab in the Claude Console may list the deprecated scope `org:billing_attribution` in addition to `billing:attribution`, the scope that lets an app bill its customers. Removing `org:billing_attribution` can't be undone, so removing it to see what happens is not a reversible experiment.

The two names are easy to confuse, so read them carefully before editing the tab. `billing:attribution` is the one that a correctly configured app shows turned on under **Billing**, while `org:billing_attribution` is the deprecated one.